**Look before editing an advisor's model**

Omitted settings are preserved in one case and reset to defaults in another, so retrieve the agent and check which case applies before changing the model of its advisor (the second model it consults). Where omissions are preserved, `type` plus `advisor` is all you send; that is the `multiagent_20261001` type. Where omissions reset, the entire retrieved block goes back with the new advisor model; that is the `coordinator` type. Both are types of the `multiagent` block in Claude Managed Agents (beta).